Sending `"between_tools"` as `thinking.type` to `claude-sonnet-5-5` (Claude Sonnet 5.5) turns off thinking on the Messages API, provided that effort is `high` or lower. What it removes is the reasoning that Claude would do up front. Progress updates are not removed, and they continue to arrive as thinking blocks. When the request includes no tools, the response holds text and nothing else.

```python
thinking={"type": "between_tools"}
```